# Choosing an authentication approach for Claude Desktop on 3P with Amazon Bedrock

An IT administrator who deploys Claude Desktop on 3P against Amazon Bedrock picks an approach by answering two questions: do end users already work with AWS, and does the organization need per-user identity in CloudTrail? The five options map to these situations.

**A proof of concept or a single team.** Use a bearer token (`inferenceBedrockBearerToken`). Devices need no preparation, and it is the simplest start. The token is a long-lived shared secret distributed in the managed profile, so CloudTrail gets no per-user identity. It is not recommended for broad rollout.

**Many users who have no AWS tooling.** Use in-app AWS sign-in (the `inferenceBedrockSso*` keys). People sign in through IAM Identity Center inside the app. There is no per-device prerequisite, the AWS CLI is not required, and CloudTrail identifies each user.

**Developers who already use the AWS CLI.** Use a named profile (`inferenceBedrockProfile`). It also gives per-user CloudTrail identity, but every device needs AWS CLI v2 and a pushed `~/.aws/config`. IT can distribute that file directly, and the app runs `aws sso login` for the user when the session expires.

**An authenticating proxy in front of Amazon Bedrock.** Use identity provider sign-in (`inferenceIdpOidc`), which has no per-device prerequisite. Users sign in with the organization's identity provider, and the proxy calls Amazon Bedrock with its own AWS credentials. Per-user identity sits at the proxy.

**An existing LLM gateway that speaks the Anthropic Messages API.** Configure the gateway provider instead of Amazon Bedrock. The gateway holds the AWS credentials, the app authenticates only to the gateway, and per-user identity sits there. Devices need nothing in advance.